Emails, folders, contacts and related mail activities can all be handled by an AI assistant through one connector in the Claude marketplace on claude.com. Its listing says it can search, read, organize and manage these items, so its reach extends beyond messages to the folders and contacts of a mailbox. That connector is the Zoho Mail MCP connector, also called the Zoho Mail MCP Server.